**Why a claude.ai connector may be limited to form-mode elicitation**

If an MCP server is reached from Claude Code as a claude.ai connector over an earlier protocol revision (2025-11-25 or older), it can ask the user for input only through a form. URL mode, which sends the user to a browser link for a flow such as sign-in, isn't permitted there. The same limit covers Claude Code's other earlier-revision connections, apart from those to stdio, `sse`, `http`, and `ws` servers in the user's own MCP configuration, which get both modes from v2.1.287. The limit comes from the capability Claude Code declares on connecting: the bare `elicitation: {}`, with no `form` or `url` keys.